A ski resort's operations assistant already looks up regional snowfall online with `web_search_20260318` and `web_fetch_20260318`. The next feature has Claude analyze uploaded lift ticket spreadsheets and plot sales. A teammate offers an old snippet that declares an earlier version of the sandbox in which Claude runs code.

The snippet would break the request. The Claude API rejects older code execution versions alongside web tools dated `_20260209` or later. An application that needs code execution for its own data analysis, file processing or visualization includes `code_execution_20260120` or later next to those web tools:

```json
{
  "tools": [
    { "type": "web_search_20260318", "name": "web_search" },
    { "type": "web_fetch_20260318", "name": "web_fetch" },
    { "type": "code_execution_20260120", "name": "code_execution" }
  ]
}
```

The third entry is there for the spreadsheets. The web tools' built-in filtering of search results needs no such declaration.